For `HTTP 403 Forbidden` in the tunnel client's log, check each restriction that your organization uses on its Claude Enterprise MCP tunnel traffic. A new token doesn't help. The fixes are these:

* **IP allowlist:** Ask an Owner (Owner or Primary Owner) to add the missing egress address.
* **Forward proxy:** Allow WebSocket upgrades.
* **Tenant Restrictions:** On the forward proxy, include the tunnel's organization in any such list.